**How to run the execution feasibility check in the portfolio-rebalance-review skill**

The portfolio-rebalance-review skill is part of Claude for Financial Advisors, Anthropic's plugin of advisor workflows for Claude Cowork. Before a draft rebalance plan is finalized, the skill instructs Claude to run an execution feasibility check. The rule for the check is to flag practical obstacles to a trade and never to assume them away in silence.

1. **Look for fractional share counts.** When the arithmetic produces a fractional number of shares, Claude notes it and suggests whole shares or a dollar-based order, if the custodian supports one.
2. **Mark every mutual fund order.** Such an order is subject to the fund's minimum and to its daily cutoff for net asset value (NAV). Claude tells the advisor to confirm both with the custodian or the fund company, and it doesn't assume a number for either.
3. **Mark less-liquid ETFs.** For international, high-yield and muni ETFs, the flag says that the premium or discount to NAV should be checked at the time of trade.
4. **Record the block-trading limit.** Block trading means trading the same security across many households at once. The skill is designed around a single household, so block trading is out of scope. Claude notes it as a known limitation and makes no attempt to aggregate.

All four items end in a note to the advisor, because the skill only drafts a plan. It never stages, places or executes an order. Any order that follows from the plan goes through the advisor's own custodian workflow.